Files belonging to one matter stay off limits while Claude works on another, unless `Cross-matter context` is set to `on`. That rule applies when matter workspaces are enabled in Anthropic's corporate-legal plugin, alongside two others: context and overrides specific to the matter come from the active matter's `matter.md`, and outputs go to `~/.claude/plugins/config/claude-for-legal/corporate-legal/matters/<matter-slug>/`. All three instructions appear in the written-consent skill, which drafts unanimous board and committee consents, in the anthropics/claude-for-legal repository.